**How detailed is the sample kitchen renovation prompt in Claude Academy? I want to model mine on it.**

It is quite specific. The prompt, from the use case "Turn inspiration into design plans," asks Claude to research five categories: countertops, cabinets, flooring, backsplash, and hardware. It wants 3-5 options per category at budget, mid-range, and premium levels, with brands, pricing, quality ratings, and investment priorities.

It then requests a workbook with four parts:

- a style guide, including a color palette with hex codes
- a material database with pricing, quality scores, and color-coded priorities
- three packages with material selections and auto-calculating formulas
- an ROI (return on investment) sheet with financial projections, splurge-vs-save guidance, and an implementation timeline